**Q: Can my Claude in Chrome email cleanup run on a schedule, say while my laptop is asleep overnight?**

It can run on a schedule, but not while the computer sleeps. The scheduling is done in Claude Desktop:

1. Open Claude Desktop and set up a scheduled task.
2. Use the same cleanup prompt, and add a line asking Claude to use Claude in Chrome.
3. Set the task to require your computer.

The scheduled task works only while your computer is awake, with both Claude Desktop and Chrome open. If the machine is asleep or either application is closed, it won't work, so pick a time when the computer is on and both are running.